An engineer changes a federation rule from 600 seconds to 3,600 seconds, yet the Claude API tokens still last 480 seconds. The workload's identity provider JWT has 4 minutes left when presented, and double that remainder is 480 seconds. The smaller number applies, with a floor of 60 seconds, so that the Anthropic token outlasts the identity behind it by only a small margin. In Workload Identity Federation, this JWT bound limits the result however high `token_lifetime_seconds` is set.